**The tasks primitive as the durable option in SEP-2575**

The tasks primitive of the Model Context Protocol (MCP) provides explicit mechanisms for fetching results after a connection drop. SEP-2575, a Final proposal created 2025-06-18 to make MCP stateless, says that workloads needing durability or resumability MUST use it. Tasks take over this role from resumable SSE streams (reconnection via `Last-Event-ID`), which the same proposal removes. SEP-2575 is a historical record of the accepted design, so the current MCP specification should be consulted for authoritative requirements.